**A null check that stops working once Resumable Messages is on**

Code that treats any non-null details object as a refusal works only under the default behavior of the Claude API, where responses that stop for another reason leave that object `null`. Turning on Resumable Messages populates it on every response, with a `type` that mirrors the stop reason, so the shortcut would flag ordinary responses as refused. The object in question is `stop_details`. Comparing `stop_reason` with `"refusal"` gives the right result whether or not Resumable Messages is enabled.